**Why one analyst gets the company's updates and another doesn't**

Two analysts found the same "Quarterly Reporting" entry in their Cowork project lists without having created it. Months later, IT revised it. Wen received the revision, while Marcus, who had reworded the instructions, did not.

Their organization deploys Claude Desktop with its own model provider, and such an organization can add ready-made projects to a user's list. A Cowork project bundles folders, instructions, links and memory for recurring work. Each user's copy is theirs to change, archive or delete.

Later changes from the organization reach a copy only while its name, description and instructions remain unchanged by the user. Marcus's edit to the instructions therefore stopped the updates. Deleting his copy is no way to get a fresh one, because a deleted ready-made project doesn't come back.